# Pre-flight checklist: marking exits on scanned floor plans (Python SDK)

This tool asks Claude Opus 5.6 for bounding boxes around the exits on a floor plan.

```python
import anthropic

client = anthropic.Anthropic()
message = client.messages.create(
    model="claude-opus-5-6",
    max_tokens=1024,
    messages=[
        {
            "role": "user",
            "content": [
                {
                    "type": "image",
                    "source": {
                        "type": "base64",
                        "media_type": "image/png",
                        "data": plan_data,
                    },
                },
                {"type": "text", "text": "Give a pixel bounding box for each exit."},
            ],
        }
    ],
)
```

Here `plan_data` is the base64-encoded scan. Run through these checks first.

1. **Size.** Claude Opus 5.6 is on the high-resolution tier: 2,576 px on the long edge and 4,784 visual tokens (28×28-pixel patches). A larger scan is downscaled, and room labels might lose legibility. Consider pre-resizing, cropping, or both.
2. **Crop.** Labels must be readable and not too small, but cutting away corridors only to enlarge the lettering removes context the task needs.
3. **Compression.** JPEG or lossy WebP would shrink the request and can cut latency. The cost is artifacts that can hurt results, particularly after repeated passes; heavy JPEG compression can make labels hard to read. Open the files actually being sent and judge them.
4. **Coordinate frame.** The boxes are absolute pixels on the resized image Claude processed. Either pre-resize the scan or rescale the boxes to fit the original.
5. **Resize guard.** Marking the image block with `"oversized_image": "error"` makes the API reject an oversized scan rather than resize it, which keeps a mismatch from slipping through.
6. **Review.** The coordinates are approximate and need verifying. High-stakes uses call for careful checking, and work demanding perfect precision should not run without human oversight, so a person confirms each exit.